**Why an MCP tool may be missing from `tools/list` over Streamable HTTP**

One malformed tool definition should not stop a Model Context Protocol server's other tools from working. For that reason, MCP 2026-07-28 requires a Streamable HTTP client to drop just the offending tool from the `tools/list` result, leaving the valid ones usable. A logged warning naming the tool and giving the rejection reason is recommended, so logs are a place to look. A stdio client, or one on another transport, is allowed to disregard the annotation involved. The trigger is a constraint violation in the tool's `x-mcp-header` value, the annotation that mirrors parameters into headers.